**Two plan sections that stay empty after the audit**

"Evals" and "Changes" are the only parts of the plan left unfilled when the audit of a multi-agent system ends. The first waits for step 1, and the second gets its content over time, as each change is made. Everything else is completed in the audit itself, starting from a copy of the template `templates/PLAN.md` placed at `single-loop/PLAN.md`. These are the instructions Claude follows in Step 0 (Audit) of Anthropic's single-agent-loop-kit skill.